**`/ship` and `/steward` watches in background sessions (Claude Code v2.1.331)**

A `/ship` or `/steward` watch gained two restrictions in Claude Code v2.1.331, both involving background sessions, the conversations that run without a terminal attached and appear in agent view (research preview). First, a watch no longer started inside a background session; earlier versions allowed one to start there. Second, `/background` stopped moving a session to the background while such a watch was on. Before v2.1.331, the command moved the session and the watch ended.